A desktop support specialist at a physics department saw background reports leaving researchers' machines for Anthropic. A professor asked him whether those diagnostics revealed the names of her data files, and he didn't want to guess.

They don't. Usage telemetry and error reports from the Claude Science desktop app carry app, device, and timing data, and telemetry events also carry account and organization identifiers. They contain no conversation content, file contents, or file names. A device setting turns them off and turns feedback off along with them; no organization setting exists for telemetry. These reports are separate from requests to Claude, which do include the contents of files Claude has read. Access to the standalone app ended on December 16, 2026 (January 8, 2027 for Enterprise).